**Why a retired bucket still has objects in it**

Finding data in an Amazon S3 bucket after you've cut Anthropic off from it is expected with Enterprise Frontier Safeguards, a beta feature. Revoking access empties nothing. Existing Transcripts and Safety Cases go away when the lifecycle rules on your bucket expire them. One category needs manual deletion once access is removed, and that category is Sealed Safety Data.